The `match` block of a Workload Identity Federation rule on Claude Platform determines whether Anthropic accepts an incoming JWT. It offers four matchers: `subject_prefix`, `audience`, `claims` and `condition`. The JWT must satisfy every matcher that is populated. At least one of `subject_prefix`, `claims` or `condition` has to be set, and Anthropic rejects a block that holds only `audience` or nothing at all. The requirement guards against rules that would accept every token from an issuer.